**I build plugins and hooks for Claude Code, and my habit is to restart after adding a plugin skill and to relaunch with `--debug` whenever a hook fails. Are those steps still necessary?**

Claude Code 2.1.98, released April 9, 2026, eased both habits. That version improved `/reload-plugins` so that it picks up skills provided by plugins with no restart needed. It also changed how hook errors appear in the transcript: each one began including the first line of stderr, so that you can diagnose the failure without `--debug`. Note that what the transcript shows is the first line of stderr, so read that line before deciding to relaunch.